**Q: First time verifying JWT signatures. For the grants that Claude Managed Agents sends, how do I pick the key, and which algorithms are off limits?**

The grant's header tells you which key to use. On a workload authorization grant (beta, available by request), the `kid` value identifies one of the issuer's keys, and you verify the signature with that key.

Next, compare algorithms. The `alg` in the grant's header must equal the `alg` of that key, which is currently `ES256`. The rule is the match with the key's own `alg`, so compare against the key.

Two things are never acceptable: `none` and any HMAC algorithm. Your authorization server issues no access token for a grant that declares either.